**Surely Anthropic's engineers recommend a custom agent for pretty much any task a customer brings them?**

They don't. Before scoping an agent, Anthropic's forward deployed engineering (FDE) team asks whether another solution would handle the work better. If an existing Claude product already covers the task, the team suggests starting there. It also notes that a different tool may be the better fit: an ML model is often better for prediction, an OR (operations research) solver for optimization, plain code for fully deterministic workflows, and a single API call for a one-pass classification or summarization task. Only after simpler options are ruled out does the team move on to its "should this be an agent?" checklist.